Hobby woodworkers ask a workshop-planning app two kinds of things. Some want the meaning of a joinery term right away. Others want a cut list that squeezes a bookcase out of two plywood sheets, and they won't trust the answer unless they can follow the working.

Claude Sonnet 3.7 fit both requests when it launched on February 24, 2025. Anthropic described it at the time as its most intelligent model yet and summed it up as one model with two ways to think. Claude Sonnet 3.7 could produce near-instant responses, which suited the glossary question. It could also show its extended thinking step by step, which suited the cut list, because the woodworker could read the reasoning before sawing. The app's developer could send both kinds of question to that single model.